**Q: Testing an MCP App on a connector I added by URL. The `[mcp-ext-apps-host]` console line about `frameDomains` says `was opened without the sites its resource declares`. Does my org lack the embedding feature?**

No, that wording means embedded sites are available for your custom connector in that conversation. The view opened without your site for one of two reasons: the origins that you declared weren't allowed, or they didn't pass Claude's own check.

With a custom connector, Claude lists the declared origins and asks the user to allow them, and a site loads only after the user does. The view gets every origin declared in an accepted form or none of them. Availability in this conversation doesn't carry over to all others, and Claude can ask again in a new one.